A purchasing supervisor knows exactly how supply requests should move through his department, but he has no formal specification, only a few paragraphs of notes. A colleague in another department has the opposite: a finished design document and nothing built yet.

Both can use the "build" skill of Automation Anywhere Code, a plugin in the Claude marketplace. The skill builds Automation Anywhere solutions from a plain-language description or from a design document, either a PDD (Process Design Document) or an SDD. The supervisor describes the workflow in his own words, and his colleague supplies her document.

The skill works directly in Control Room through its API, and what it builds is a Process, with parts such as a start form, steps and approvals. The plugin's "onboarding" skill provides the connection between "build" and a real Control Room tenant, once per machine.